Suppose an engineering group files tickets all day and wants Claude to file them through a connector to the ticket tracker, and the risk owner for that group is comfortable with Claude writing there. In Claude Enterprise, that group still begins with the same read-only access as other groups. Write access follows after the need has become visible in practice and the risk owner has approved the grant. This option, which also suits work like updating pages, is called "write, phased in with sign-off."